**My morning digest widget from Claude for iOS shows content from my apps, yet it never asked permission. If I delete the widget, is all that content gone?**

The missing prompt is expected: a custom widget that gets an app's content from a scheduled task or a chat doesn't ask for access. A scheduled task can use most apps you've connected to Claude, including ones you connect later, and deleting the task stops new content. Deleting the widget removes the content from the widget, but copies may still exist elsewhere, for example, in the chat where you made it. Custom widgets are in beta on Pro, Max, and Ultra.